**My understanding is that Qonto eventually wants its AI agents to reach out to me, rather than me opening the app whenever something needs doing. Have I got that right?**

That matches Qonto's medium-term ambition as described by Sophie Cornay, Business Unit Manager of its AI Lab. Qonto, a business banking and bookkeeping platform, runs its in-app agents' most complex work on Claude. "The next step is moving to proactivity," Cornay said. "We start to pull the user when their attention is required, when there is an alert, versus having the user go into the app to perform tasks. This, we believe, at some point may disappear." She described a goal, not a shipped feature, and she offered the disappearance of going into the app to perform tasks as a possibility that Qonto believes in.